Console Admin API keys, which organization admins create in the Claude Console, reach a limited part of the Claude Compliance API. Depending on when the key was created, that part is the Activity Feed (`read:compliance_activities`) and Safety Cases and Safety Notices. An endpoint that needs any other scope returns 403 Forbidden to such a key.